On Monday, Claude could submit jobs to an internal render service from the animation team's Slack channel. On Tuesday, Diego added a rule that explicitly permits the service's host, and submissions stopped working.

Diego added an allow domain entry to a Claude Tag bundle through the Claude Tag API (beta, Claude Enterprise plans), and an allow entry can take access away. When the channel's environment already allows a host, the entry limits Claude to the entry's methods and paths. The default methods are `GET`, `HEAD` and `OPTIONS`, so `POST` requests stop.

He can update the entry with `POST /bundles/{bundle_id}/domains/{id}` so that `methods` includes what Claude needs:

```json
{
  "match": {
    "hosts": ["render.example.com"],
    "methods": ["GET", "HEAD", "OPTIONS", "POST"]
  },
  "action": {"type": "allow"}
}
```

Alternatively, `DELETE /bundles/{bundle_id}/domains/{id}` removes the entry. Both requests need the `write:claude_tag` scope.